**Repeated approval stops in auto mode on Windows**

Windows users of Claude Code 2.1.232 could see auto mode halt again and again for manual approval on ordinary Bash commands shaped like `cd <dir> && <command> > file`. This was a regression, and the next version corrected it. That version also rolled back the Bash permission changes 2.1.232 had made for input redirections (`< file`) and for Cygwin-style symlinks on Windows, with Anthropic's changelog stating that "a narrower version will return in a later release". The fix and the revert both shipped in Claude Code 2.1.233.